**Keeping PHI out of Claude's reach in Slack**

Protected health information (PHI) has to stay away from Claude in Slack. Where even one person in the workspace handles it, set things up so that any place that might contain PHI is closed to Claude in three ways: no reading, no searching and no connecting. Organizations on a Team plan should not deploy it in such a workspace at all. The reason is that Anthropic's Business Associate Agreement (BAA) does not count this Team and Enterprise product, Claude Tag, as a HIPAA-eligible service, so PHI must never be submitted to it.